**`foreign_prefix`: a keying bug with no pair diff**

`foreign_prefix` (kind `unrelated`) marks a block replayed to the Claude API from some other conversation. No pair diff exists for it, because the block comes from a different conversation altogether. The preserved thinking diagnosis uses this label on long conversations only; a short one reports the same bug as an ordinary `multiple` / `system_and_tools_changed`. Session keys and multiplexed stores are where to investigate, and the fix is to correct the session keying.